**Q: What steps does Brand Voice's discover-brand agent go through once it's launched?**

The discover-brand agent in Tribe AI's Brand Voice plugin runs a four-phase discovery algorithm, and it does so autonomously. Phase one, Broad Discovery, consists of parallel searches across platforms. Phase two, Source Triage, categorizes and ranks the sources that turned up. In phase three, Deep Fetch, the agent retrieves the top sources and extracts from them. The final phase, Discovery Report, delivers structured output that includes open questions. The plugin's discover-brand skill launches the agent through the Task tool and has Claude present the report when the agent returns.